During planning for a freight-quoting portal, the architect has to choose which of the Rust SDK's cloud platform clients the service will be built on. Next quarter's roadmap includes a Claude agent that drafts quotes, built with Claude Managed Agents, whose beta methods sit under `client.beta()` in the `anthropic` crate (for example `client.beta().agents()` and `client.beta().environments()`).

That roadmap item constrains the choice. Among the crate's cloud platform clients, two expose the Managed Agents methods: `platforms::aws` and `platforms::google_cloud`. The remaining cloud platform clients do not have them. If the portal reaches Claude through a cloud platform client and is going to create agents or environments, it should be written against one of those two. Picking any other cloud client would leave the agent calls with no method to invoke.